**Q: I just turned on alpha channel mode in the Zoom Windows Meeting SDK. White pixels in the mask are the background I should erase, right?**

No, it is the other way around. According to the raw video capture guide in the Zoom plugin for Claude, part of Anthropic's knowledge-work-plugins repository, the alpha buffer is a grayscale mask in which white (255) marks the foreground, meaning the participant's body. Black (0) marks the background to be removed, and gray values are used for edge blending. The mask comes from the `YUVRawDataI420` frame and is only available when alpha channel mode is enabled, which requires a meeting host with a raw streaming token:

```cpp
char* alphaBuffer = data->GetAlphaBuffer();
unsigned int alphaLen = data->GetAlphaBufferLen();
```